A `thinking` block filled with thinking titles gets no special treatment in the Claude Messages API. Titles are short status lines that take the summary's place when a streamed request sets `display: "titles"` and sends the `thinking-display-titles-2026-12-01` beta. The block around them works like any other `thinking` block, so it should be sent back unchanged, following the same rules that govern sending thinking blocks back in general.